**How to move AI know-how from individuals to the organization: Block's advice**

Asked what he would tell other engineering teams working with frontier models, Bradley Axen, Head of AI Capabilities at Block, focused on where knowledge is stored. His answer, from an Anthropic interview published October 8, 2026, can be read as three steps.

**Step 1: Recognize what individuals are learning.** Axen said Block has thousands of people working with AI who are pushing the frontier of what it can do. They learn what works as individuals, and they improve the systems around them.

**Step 2: Look at what personal setups make possible.** Axen used himself as the example. He is not a front-end developer by trade, yet he can work in the Square web front end because of a bunch of local skills kept on his laptop. Square is Block's product for sellers.

**Step 3: Record the knowledge in a shared system.** In Axen's words, "Organizational maturity comes when all of this context and organizational knowledge is remembered at a system level, not an individual level." Block's goal, as he stated it, is to document everything it is learning from the people doing the work and to place it in a system where everyone benefits.

Axen also described the result Block wants from this effort: every time someone runs an agent, that person knows the agent has the best context available to contribute to the work.